**Design note: adopting Rust for a release-notes summarizer**

*Decision.* The summarizer will call the Claude API through the Anthropic Rust SDK, the `anthropic` crate.

*Why it fits.* The library is async, so API calls are awaited, and it gives a type to each request we send and each response we get back. We work with structs and enums such as `MessageCreateParams` and `Model`.

*Risk.* This SDK is a beta. Until it reaches version 1.0, a minor release can include breaking changes. We will therefore treat each minor upgrade as a change that needs a build and a test run.

*Toolchain.* Build machines need Rust 1.94.1 or newer. Anthropic writes its samples for the latest stable Rust, so that is the version to reach for when copying one.

*Dependencies.* There are two, the SDK and the Tokio async runtime:

```bash
cargo add anthropic
cargo add tokio --features macros,rt-multi-thread
```

*Proof of concept.* The smallest program creates a client from the environment, builds the parameters, awaits the call and prints the reply's text:

```rust
use anthropic::{
    Client,
    types::messages::{MessageCreateParams, MessageParam, Model},
};

#[tokio::main]
async fn main() -> anthropic::Result<()> {
    let client = Client::from_env()?;

    let params = MessageCreateParams::builder()
        .model(Model::ClaudeOpus5_6)
        .max_tokens(1024)
        .messages([MessageParam::user("Summarize: fixed login bug, added dark mode.")])
        .build();
    let message = client.messages().create(params).await?;
    println!("{}", message.text());
    Ok(())
}
```

The three message types are imported from `anthropic::types::messages`, while `Client` sits at the crate root. Because `main` returns `anthropic::Result<()>`, the `?` operator passes SDK errors up from both client creation and the request.